Cache-aware ITPM describes how the Claude API's default input tokens per minute limits are counted: only uncached input is included. `input_tokens` (tokens after the last cache breakpoint) and `cache_creation_input_tokens` (tokens being written to the cache) both count, while `cache_read_input_tokens` (tokens read from the cache) do not. The API estimates ITPM usage at the beginning of each request and adjusts the estimate during the request to reflect the input tokens actually used.